**Q: Swarm sizes in the multi-agent-swarm launch command?**

There are five: 2, 3, 4, 6 or 8 agents. The launch command of the multi-agent-swarm plugin, reproduced in the command-development skill of Anthropic's plugin-dev plugin for Claude Code, asks this first in its interactive mode, which applies when the user gave no task list file. It uses the AskUserQuestion tool and pairs each size with a hint about project scale:

```markdown
Question: "How many agents should we launch?"
Header: "Agent count"
Options:
  - 2 agents (Best for simple projects)
  - 3 agents (Good for medium projects)
  - 4 agents (Standard team size)
  - 6 agents (Large projects)
  - 8 agents (Complex multi-component projects)
```

Four agents is the option described as the standard team size.